Before each session, a backend engineer named Kofi pastes a note into Claude that lists his job, his current migration work, his liking for terse answers and his coding conventions. His team is one of the small number of Team and Enterprise organizations on Claude's legacy memory experience, and its memory covers the same ground as his note.

Legacy memory concentrates on work-related context that improves collaboration:

- the user's role, projects and professional context
- communication preferences and working style
- technical preferences and coding style
- project details and ongoing work

This information shows up in the memory summary, which is a synthesis of chats outside projects, or in the project summary that each project keeps separately. Kofi can turn memory on in Settings > Your Claude (Settings > Capabilities in the older layout), provided an Owner has enabled it if he is on Enterprise.